**How to recognize and turn off idle compaction in VS Code and Claude Desktop's Code tab**

Idle compaction summarizes a long conversation after it has gone unused. These steps cover confirming that it has happened and disabling it, for people working in the VS Code extension or in the Code tab of Claude Desktop.

1. Check whether the conversation qualifies. Idle compaction applies to conversations of 200K tokens or more that have been left idle for about an hour.

2. Look for the notice. When a conversation has been compacted in the VS Code extension or the Code tab, a notice appears that says "a summary written while you were away."

3. Know what the next message will carry. If the prompt cache has expired, the next message sends the summary in place of the whole conversation.

4. To turn the feature off, open `settings.json` and set `idleCompaction` to `false`:

```json
{
  "idleCompaction": false
}
```

The setting's name is written as one word with a lowercase first letter and a capital C, and the value that disables the feature is `false`.